**Unreferenced servers and dangling toolsets**

"Unreferenced server" and "dangling toolset" describe two mistakes that make the API reject an agent definition in Claude Managed Agents (beta). An unreferenced server is an `mcp_servers` entry, declaring a Model Context Protocol server, that no `mcp_toolset` in `tools` points to. A dangling toolset is an `mcp_toolset` whose `mcp_server_name` matches no declared server. A valid definition has neither: each server is referenced, and each toolset resolves to a declared server.